**`system.message`: privilege level and duration**

A `system.message` event has two defining properties in the Claude Managed Agents beta. First, the text it carries reaches the agent as privileged, system-level context. Second, its effect is lasting: it begins with the turn that the event accompanies and continues through all subsequent turns of that session. An application therefore does not have to repeat the same context on each later turn. The event is accepted only for agents whose primary model supports it.